An MCP server that alters its tool list partway through a conversation changes the tools ahead of earlier thinking blocks, which Claude Sonnet 5.6 rejects by default, so pin the list if it can change. The application's own Messages API code needs the same scrutiny: find every place that edits an earlier turn and substitute another method, such as changing instructions or tools without an edit. Teams whose history is managed by a product like the Claude Agent SDK might have no work to do. The goal, reached before switching models, is an append-only conversation.